**Keeping a file store exclusive**

A file store, the bucket or directory behind the preview Files API, should be reachable by exactly one self-hosted Claude Managed Agents deployment. The reason is deletion risk: a server that runs on a copy of your database can delete your files. Staging servers set up from a copied database are the typical case, so don't grant them access to the store that your main deployment uses.